**Choosing whether organization rules or repository rules win**

A GitHub organization that uses Claude Approvals can end up with two sets of approval rules for one file: a rule from the shared policy in the config repository, and a rule from the repository's root `.claude/approvals.yml`. Approvals treats the shared organization policy as the parent and the repository's root file as its child, so the ordinary parent-file mechanism decides the outcome. That mechanism is the `nested` key, written on the organization's rule, and its three values are `overwrite`, `inherit` and `bypass`.